**My agent needs shell access for builds, but it must never modify its copy of our runbook memory. What are my options?**

Mount the memory path read-only. In a self-hosted Claude Managed Agents sandbox, there are two ways to stop an agent from altering its local view of a `read_only` memory store: disable the `bash` tool, or make the path under `/mnt/memory/` a read-only mount. Your builds depend on bash, which leaves the mount.

Marking the store `read_only` isn't enough by itself, because that setting blocks only uploads to the store Anthropic hosts. Without one of the two extra measures, bash can edit the local files, and later tool calls in that session see the edited version until the store next changes that memory. For an agent with no need for a shell, disabling `bash` is the alternative.